An approved company may find the terms of the beta Enterprise Frontier Safeguards (EFS) program closed to it while the data retention exemption stays within reach. The exemption lets Covered Models (those requiring data retention) run under the vendor's Legacy zero data retention, and it remains available wherever Legacy ZDR applies. Pursuing EFS in this state means clicking **Contact support**. For an application made from a software vendor's link, the Verification Portal marks this case by showing **You're approved** alongside **Set up organizations**.